At swarm launch an agent has no pull request yet, so its settings file starts out with `pr_number: TBD`, alongside `enabled: true`. After the PR exists, `sed "s/^pr_number: .*/pr_number: $PR_NUM/"` writes an updated copy to `temp.md`, and `mv` puts that copy in place of the settings file. The initial file comes from a heredoc that opens like this:

```bash
cat > "$WORKTREE_PATH/.claude/multi-agent-swarm.local.md" <<EOF
```

The heredoc is in `commands/launch-swarm.md`, part of the multi-agent-swarm plugin for Claude Code.